**Worked example: request logging for Go and TypeScript services**

A team calls the Claude API from one Go service and one TypeScript service. For each call it wants to log the request ID, the organization, and the workspace.

**Step 1: error responses.** The ID is already on the SDK error. The TypeScript service reads `requestID`, and the Go service reads `RequestID`. Either value matches the `request-id` header that accompanies every response and the `request_id` field in the error body.

**Step 2: successful calls.** Here the two SDKs diverge. TypeScript exposes `_request_id` on the top-level response object. Go supplies the ID through its raw-response accessor, `option.WithResponseInto()`.

**Step 3: organization and workspace.** These values arrive in the headers `anthropic-organization-id` and `anthropic-workspace-id`. The Go service reuses `option.WithResponseInto()`, and the TypeScript service adds `.withResponse()`. A service in another language would use `with_raw_response` in Python, `.withRawResponse()` in Java, `WithRawResponse` in C#, `->raw` in PHP, or `.with_response()` in Rust. A Ruby service would read the headers in middleware.

**Step 4: a move to Claude Platform on AWS.** Should the team deploy there, the log needs another column for `x-amzn-requestid`, read through those same accessors. That AWS ID is primary and serves CloudTrail searches, while the secondary `request-id` goes into Anthropic support tickets.